Mei, a curriculum designer, upgraded her Claude account to the Team plan last week, keeping the same organization. She had a project of lesson outlines that was set to public. A newly invited teacher says he can't open it, and Mei has started emailing him copies.

The visibility change is part of the upgrade. After an in-place upgrade to the Claude Team plan, where the existing organization is converted and keeps its organization ID, public projects in the account become private once the upgrade is complete.

Emailing copies isn't needed. Project owners can give others in their organization access to a project from its Share menu. Mei owns the lesson outlines project, so she opens it, goes to the Share menu and grants the teacher access. Any other project of hers that was public before the upgrade is now private as well and can be shared the same way.